**Q: I always thought of Yelp as a restaurant thing. Is the Claude plugin only useful for picking where to eat?**

No, it is pitched more broadly than dining. The Yelp plugin's listing in the Claude marketplace presents it as a tool for everyday local needs and gives a range of examples: "from finding a contractor or auto repair shop to discovering a restaurant and making plans." Restaurants are one end of that range, and service businesses such as contractors and auto repair shops are the other. The listing also says you can search for any local business need, and it includes a quote-request feature specifically for service professionals.